# Troubleshooting data exports in a Claude organization

These entries cover the organization export, which only a Team or Enterprise Primary Owner can run, and the personal export that members get when "Allow members to export their own data" is on.

**I have the emailed link for the organization export, but I can't download the file.**
Check whether you are signed in. The link lets you download the data only while you are signed in to your Claude account.

**I'm signed in and the link still won't open.**
It may have expired or been used already. A link stops working 24 hours after its creation, and it may be good for a single use. Repeat the export from Organization settings > Data and privacy by clicking "Export Data" again, then download the file immediately when the new link arrives.

**I'm a member, the setting is on, and I can't find an export option on my phone.**
Personal exports aren't offered in Claude for iOS or Claude for Android. Open Claude on the web or Claude Desktop and go to Settings > Privacy.

**I'm the Primary Owner, I turned the setting on, and I have no "Export data" button under Settings > Privacy.**
This is expected. Primary Owners don't see the personal button even with the setting enabled. Export the whole organization's data from Organization settings > Data and privacy, on the web app or Claude Desktop.